**I'm new to MCP and keep seeing curly braces in things like `file:///{path}`. Is that some syntax MCP made up?**

No, it comes from an existing standard. That string is a URI template as defined by RFC 6570. In the Model Context Protocol (MCP) schema version 2026-07-28, it appears in the `uriTemplate` field of a `ResourceTemplate`, the object a server uses to describe a template for the resources it makes available. The template can be used to construct resource URIs, so `file:///{path}` is a pattern for building addresses and not the address of one resource.

The field is required, so every `ResourceTemplate` must have it:

```json
{
  "uriTemplate": "file:///{path}",
  "name": "Project Files",
  "description": "Access files in the project directory"
}
```